**The `mcpServers` configuration key**

`mcpServers` is the JSON key under which Model Context Protocol (MCP) servers are added to your configuration for use with Claude. Each server is a named entry with a `command`, an `args` array and, where needed, an `env` object of environment variables:

```json
{
  "mcpServers": {
    "memory": {
      "command": "npx",
      "args": ["-y", "@modelcontextprotocol/server-memory@2.2.2"],
      "env": {
        "MEMORY_FILE_PATH": "/path/to/memory.jsonl"
      }
    }
  }
}
```

Here the entry is named `memory`, the command is `"npx"`, and `args` holds the package name pinned to an exact version.